Product demos that an appliance retailer pipes into Zoom calls look choppy to viewers. The engineer had hard-coded one picture size and one speed, and he wonders what numbers the connection can handle.

The Zoom Meeting SDK for Windows suggests those numbers for a virtual camera, a custom video source implementing `IZoomSDKVideoSource`. In the `onPropertyChange` callback it passes a `VideoSourceCapability` whose `width` and `height` fields give a resolution and whose `frame` field gives a frame rate. The guide in the Zoom plugin (partner-built/zoom-plugin in anthropics/knowledge-work-plugins) advises respecting these suggestions so the frame rate matches the network. Its example saves them as targets:

```cpp
void onPropertyChange(IList<VideoSourceCapability>* caps, VideoSourceCapability suggest) override {
    target_width_ = suggest.width;
    target_height_ = suggest.height;
    target_fps_ = suggest.frame;
}
```

For choppy video, the guide names wrong timing as the cause and matching the suggested FPS as the fix.